**Q: I only need Zoom attendance numbers for a batch analytics job after meetings finish. Do I have to set up any event system?**

No, the Reports API covers that. The "Retrieve Meeting Details and Subscribe to Events" guide in the partner-built Zoom plugin for Claude describes it as historical data, so latency does not apply. It has account-level scope and low setup complexity, and the guide calls it best for batch processing and analytics.

Historical analysis uses the plugin's `zoom-rest-api` skill only: get the meeting, then poll reports after the meeting ends. The guide's participant report request looks like this:

```javascript
const response = await axios.get(
  `https://api.zoom.us/v2/report/meetings/${meetingId}/participants`,
  { headers: { 'Authorization': `Bearer ${token}` } }
);
```